An admin who wants everyone with a certain role or in a certain group to get the Claude app automatically can use Rules in OneLogin. Picking people one at a time is the other way to grant access. Both approaches work for Claude Team plans, Enterprise plans, and Console organizations with a parent organization that use OneLogin for single sign-on, and the assignment is made from the Users tab.